Legacy software without an API, a step that has to be verified visually, and a workflow spread over multiple desktop applications all call for general GUI interaction that narrower tools can't provide. Claude Platform handles these by giving Claude screenshots of a whole desktop and letting it respond with mouse and keyboard actions. Any application a person can operate is drivable this way. This all-in-one option, which covers the ground of most other tools, is the computer use tool.